**Does the environment's host list affect web search and web fetch in Managed Agents, or only sandbox code?**

That depends on the environment. In a Claude Managed Agents (beta) environment with `limited` networking, `allowed_hosts` constrains both web tools:

- A tool with no domain list of its own returns pages and results only from hosts in `allowed_hosts`. Set `allowed_domains` on it as well.
- When `allowed_hosts` is empty, neither tool returns a page or a search result.
- A host you add for a web tool becomes reachable by sandbox code too.

An `unrestricted` environment doesn't limit `web_search` or `web_fetch`, and neither does a self-hosted sandbox.